**Q: In Anthropic's parallel research example, am I right that each subagent gets a fresh context and hands back only what it found?**

Yes. In the example from Anthropic's January 23, 2026 article "Building multi-agent systems: When and how to use them," every `research_subagent` has its own context window and starts from one message naming its facet, the part of the question assigned to it. It calls `client.messages.create` on the `AsyncAnthropic` client with `claude-sonnet-5-5`, `max_tokens=4096` and two tools, `web_search` and `read_document`. The lead agent receives only the extracted findings.

```python
import asyncio
from anthropic import AsyncAnthropic

client = AsyncAnthropic()

async def research_subagent(facet: str) -> dict:
    """Each subagent has its own context window"""
    messages = [
        {"role": "user", "content": f"Research: {facet}"}
    ]
    response = await client.messages.create(
        model="claude-sonnet-5-5",
        max_tokens=4096,
        messages=messages,
        tools=[web_search, read_document]
    )
    return extract_findings(response)
```